Sketching the design of a museum audio-guide builder, a developer draws a box for every helper that might write or check exhibit text. She wants to know how many sorts of helper she has to plan for.

Claude Managed Agents (in beta) has two. A predefined agent was created earlier and is listed in the lead agent's `multiagent` block. An inline agent is unsaved and gets defined at the moment work is handed out. Every subagent, meaning an agent the lead delegates to directly, is one or the other. So is every agent in a workflow run, the background execution of a program that runs many agents.

Either kind works under the `subagents` setting and under the `workflows` setting, so she picks the kind and the hand-off route separately. These settings belong to the `multiagent_20261001` type, which Amazon Bedrock doesn't offer.